A marketing lead at a furniture company has just had Claude search her team's drives and wikis for anything that describes how the company talks. The findings are on screen, and she wonders what happens now.

She is using Brand Voice, Tribe AI's plugin for Claude Cowork. Its discover-brand skill searches connected platforms for brand materials and produces a discovery report, a structured account of what was found, any conflicts between sources, and open questions. Once that report has been presented, the skill tells Claude to offer four next steps:

1. Generate guidelines now.
2. Resolve open questions first.
3. Save the report.
4. Expand the search.

The first turns the findings into brand voice guidelines, the second settles ambiguities beforehand, the third stores the report, and the fourth looks further when coverage is low. The marketing lead is offered all four and picks the one she wants.